**Escaped terminal output in the MCP Inspector CLI, mcpdo and TUI**

The three terminal clients of MCP Inspector v2 are the CLI, the TUI (terminal user interface) and mcpdo, which keeps connections open between commands through a background daemon. All three display control characters from an MCP server as visible escapes. This covers anything the server sends: names, descriptions, results, resources and error messages. As a result, a server under test cannot use escape sequences to drive your terminal.